Prompt caching leaves the content of a Claude API request intact. On turn 30 of an agentic task, the request still includes the system prompt, the tool definitions and the 29 turns before it. What differs is the bill: the portion that is already cached is charged at the cache-read rate of the model in use, a small fraction of base input. The feature is a repricing of resent tokens, and the resending itself continues on every turn.